**`marketplace_created` (Compliance API)**

`marketplace_created` is the type of the `MarketplaceCreated` object in the Compliance API activity feed, GET `/v1/compliance/activities`. It records that an admin created an organization marketplace. The new marketplace is identified by `marketplace_id`, a required string holding the marketplace's tagged ID. The activity's `actor` field is required as well, while `id` and `created_at` are optional.